**Pointing a browser tool at a specific tab**

The active tab is the default target when the Claude Platform's beta Messages API browser tools list network requests (`read_network`), read an accessibility tree (`read_page`) or capture the viewport (`screenshot`). Acting on some other tab requires naming it in the tool's input. All three tools do this through the same optional field, which accepts a string or null and is called `tab_id`.

```json
{ "filter": "interactive", "tab_id": "<tab_id>" }
```

The example above is a `read_page` input.